**Decision guide: settings file or environment variable for self-hosted Claude Managed Agents**

A self-hosted Claude Managed Agents server can take a value from its YAML settings file, from an environment variable, or from its default. These questions settle which to use.

**Does the setting carry a label?** A "file only" setting has no variable, so the file is the sole choice. An "environment only" setting must stay out of the file, or the server won't start. A label like "`bedrock` only" ties the setting to one provider, store or secret manager, and setting it while you use another also blocks startup. So does any key in the file that the server doesn't know; the error points to it.

**Are you on Docker Compose?** Keep ordinary settings in the file. Unless Anthropic's documentation directs you to, avoid defining a variable for a setting whose home is the file. Should the file depend on that setting, `docker compose up` can fail and leave you with no running server.

**What happens if both are set?** The variable takes precedence over the file, and either replaces the default. All settings have a key, while most, not all, have a variable.

**How do the two forms correspond?** Dots in a key are nesting levels:

```yaml
server:
  shutdown_delay: 30s
```

That is the key `server.shutdown_delay`. Its variable is `CMA_SERVER__SHUTDOWN_DELAY`, formed from `CMA_` and the capitalized key with a double underscore for the dot.

**Does the value change form?** Lists do: YAML list syntax in the file, comma-separated text in a variable. A duration is a number plus a unit, like `5m` or `1h`. An integer has no sign, no leading zero and no underscore.